A prompt string passes through two nested constructors on its way into a streaming Claude request in Go. It first becomes a text block, and the block then becomes a user turn inside a slice of `anthropic.MessageParam` values assigned to `Messages`. The Claude API Go SDK names these constructors `anthropic.NewTextBlock` and `anthropic.NewUserMessage`, used below with the model `claude-opus-5-6` and a `MaxTokens` of 64000.

```go
params := anthropic.MessageNewParams{
    Model:     "claude-opus-5-6",
    MaxTokens: 64000,
    Messages: []anthropic.MessageParam{
        anthropic.NewUserMessage(anthropic.NewTextBlock("Explain goroutines briefly")),
    },
}
stream := client.Messages.NewStreaming(ctx, params)
defer stream.Close()
```